# A pairing session on what `--profile` switches off

*Two engineers are looking at a terminal with the latest version of the `ant` CLI for Claude Platform. Nothing is piped into their commands; the rules that they discuss hold only when no key or token is piped in.*

**Junior:** My shell has an API key, `ANTHROPIC_BASE_URL` and `ANTHROPIC_CUSTOM_HEADERS` all exported. What survives when I run this?

```bash
ant --profile other-ws models list
```

**Senior:** Less than you'd guess. A profile is a stored, named sign-in, and the flag tells requests to rely on it. They ignore `ANTHROPIC_API_KEY` and `ANTHROPIC_AUTH_TOKEN`. If your custom headers contain an `Authorization` or `X-Api-Key` line, that line gets dropped too.

**Junior:** And the host?

**Senior:** `ANTHROPIC_BASE_URL` is ignored. `--base-url` wins if you pass it. Failing that, the profile's `base_url` is used, and a profile without one sends requests to `https://api.anthropic.com`.

**Junior:** Is `ANTHROPIC_PROFILE=other-ws ant models list` the same thing?

**Senior:** Both pick a profile for one command and leave the active profile alone. With your key exported, though, the variable form loses: the key takes precedence over it.

**Junior:** Suppose I mistype the name.

**Senior:** With `--profile`, the request fails. With `ANTHROPIC_PROFILE`, a missing profile fails only when neither the key nor the token variable is set. In your shell the key is set, so the typo wouldn't stop the request.

**Junior:** I ran `ant auth logout` on that profile last week.

**Senior:** Then `--profile` fails there as well, unless the profile holds federation settings. Sign in under it again first.